Loss of access to the models that Enterprise Frontier Safeguards (EFS) covers has two possible causes for an end customer on Amazon Bedrock. The first is Safety Cases, reports of possible misuse, going unanswered while Anthropic can't reach the platform that serves the customer; the platform asks for access back through its Anthropic account team. The second is a key or bucket that becomes unavailable and isn't restored within 24 hours, which can affect all end customers who use that bucket and key.